The Duvo plugin, which connects a Duvo workspace to Claude, includes several tools whose names refer to Duvo agents. Three are creation tools: `createAgent`, `createAgentCaseTrigger` and `createAgentFolder`. A fourth, `consumeAgentSuggestion`, refers to agent suggestions. They are listed on the plugin's Claude marketplace page, which also names starting and monitoring agent runs as a use of the plugin.